**Seeing why a prompt cache missed, now out of beta**

Developers who want to know why a prompt cache missed on the Claude API have a tool for the job that is no longer in beta. Anthropic's changelog sums up the change in one line: "See why a prompt cache missed, now out of beta on the Claude API." The feature that left beta is called cache diagnostics. It remains an opt-in feature, which a developer turns on by including the `diagnostics` object on a Messages request.